A backend developer at an online bookstore got the shopping assistant running on her laptop and now has to send its requests through the company's internal API gateway. In Anthropic's commerce-agents repository, the Messages API runtimes choose their platform through the `client=` argument on the agent; without it they use the Anthropic API. For her gateway she passes a client of this shape:

```python
AsyncAnthropic(base_url=..., auth_token=...)
```

Other platforms have their own client classes. GCP Vertex AI uses `AsyncAnthropicVertex`, Microsoft Foundry uses `AsyncAnthropicFoundry`, and AWS Bedrock uses either `AsyncAnthropicBedrockMantle` or `AsyncAnthropicBedrock`. If the bookstore later moves to one of those clouds, `client=` is the place she changes, along with any model ids that the new platform writes differently.